At a bicycle repair shop, the owner looks at a busy WhatsApp inbox. One customer asked a question that deserves an answer tied to that exact message, another wrote "thanks" and needs only a quick acknowledgment, and a third sent a parts request that the supplier should see. None of these calls for starting from a blank message. The shop uses LetsBot, a WhatsApp Business management platform, and the LetsBot connector for Claude includes three tools for working with messages that already exist. `reply_to_message` answers a message, `send_reaction` responds with a reaction, and `forward_message` passes a message on. The first suits the customer's question, the second suits the thank-you, and the third gets the parts request to the supplier.